A reminder appended after each and every tool result may have no effect on one model in particular. The pattern in question is the Claude Messages API's turn-scoped system message, a `role: "system"` entry with `clear_at: "next_user_message"` that needs the `mid-conversation-system-clear-at-2026-08-21` beta header. The model that might disregard it at that frequency is Claude Sonnet 5.5, and the recommended adjustment there is to send the reminder less often.